**Why integration guides for Zoom's React Native Meeting SDK wrapper should be version-scoped**

To avoid false assumptions during upgrades, an integration guide for Zoom's React Native Meeting SDK wrapper should be scoped to a version. Setup in the demo notes is conditional on version, with pre-`6.4.5` artifact handling as one example, and those same notes carry a non-Expo limitation. This guidance appears as the item "Version/toolchain caveat in demo docs" in the "Deprecated and Contradictions Notes" of the partner-built Zoom plugin for Claude, found in the anthropics/knowledge-work-plugins GitHub repository.